The Agent Proxy is the component that supplies the credential for the Claude Tag Datadog connector. It injects the credential at the network boundary, outside the sandbox. The credential in this case is Claude's own rather than a person's: the API key and Application key created under a Datadog service account and entered in the connector's connect form.